**Where a connector's usage numbers come from**

An organization on a Claude Enterprise plan that wants to see, connector by connector, the activity in each product, the number of users, the kind of credential they authenticated with and the tool calls they made can get all four from a single row type. That row is `AnalyticsConnectorActivity`, and a list of such rows fills the `data` array returned by the Claude API's Get Connector Usage endpoint, `GET /v1/organizations/analytics/connectors`. Requests need an API key with the `read:analytics` scope. Sending the `anthropic-version` header is allowed but not required.